**Q: What can I do with outbound calling exception rules in Zoom Phone, and how do I fetch one rule by its ID?**

A: Four operations exist at each level (account, site, user and common area). GET on `outbound_calling/exception_rules` lists the rules and POST adds one. PATCH and DELETE on `outbound_calling/exception_rules/{exceptionRuleId}` update or delete a rule. At the user level they look like this:

```
GET    /phone/users/{userId}/outbound_calling/exception_rules
POST   /phone/users/{userId}/outbound_calling/exception_rules
PATCH  /phone/users/{userId}/outbound_calling/exception_rules/{exceptionRuleId}
DELETE /phone/users/{userId}/outbound_calling/exception_rules/{exceptionRuleId}
```

As for fetching one rule, the Zoom Phone endpoint inventory in the Zoom plugin of Anthropic's knowledge-work-plugins repository lists no GET for a single exception rule by ID at any of the four levels.